A cloud engineer at a retailer runs her agents through Claude Platform on AWS. She copied a colleague's command for listing what is attached to a session, but it points at `api.anthropic.com`, and she needs the address and headers for her own setup.

On Claude Platform on AWS, the beta Managed Agents endpoint List Session Resources lives on a host that contains the AWS region, and the example request names the workspace in a header:

```bash
curl https://aws-external-anthropic.$AWS_REGION.api.aws/v1/sessions/$SESSION_ID/resources \
    -H 'anthropic-version: 2026-10-21' \
    -H 'anthropic-beta: managed-agents-2026-04-01' \
    --aws-sigv4 "aws:amz:$AWS_REGION:aws-external-anthropic" \
    --user "$AWS_ACCESS_KEY_ID:$AWS_SECRET_ACCESS_KEY" \
    -H "x-amz-security-token: $AWS_SESSION_TOKEN" \
    -H "anthropic-workspace-id: $ANTHROPIC_AWS_WORKSPACE_ID"
```

The path after the host, the version `2026-10-21` and the beta value `managed-agents-2026-04-01` match the direct Claude API call. The host, the authentication and the `anthropic-workspace-id` header are what she changes.